**I figured a DM with `@Claude` in Slack was just a private channel with the same admin-configured access. True?**

A one-to-one DM with Claude Tag follows a different path. Once you have connected a Claude account, the DM session runs with your own claude.ai account, much as a Claude Code session on the web does. It uses your credentials and your personal connectors, including any MCP servers you've added, and it can reach only what your own accounts can. Results are attributed to you, with one exception: the Claude GitHub App authors pull requests. Group DMs are different, since Claude acts with its own service accounts there. An organization Owner can also turn off DMs for the whole organization.